`skipApprovalsEnabled`, the Claude Desktop on 3P (third-party mode) key that allows "Skip all approvals" mode in tasks since version 20.3155.0, has a conditional effect on Claude in Chrome. There, Claude stops asking about most websites only when two things hold: the `autoModeEnabled` key is `true`, and the model in use supports Auto mode. Auto mode is the mode where Claude decides which actions need approval.